**Test plan for a Compliance API client's 400 handling**

These cases use mocked responses from Claude Platform's Compliance API. All the errors have status 400 and type `invalid_request_error`. Remote sessions run in the cloud, and local sessions run on users' machines.

**Case 1: bad project value.** Mock `GET /v1/compliance/apps/sessions/remote` to return `project_ids[] holds a value that is not a valid project id.` The client should report the failure and not resend the request unchanged.

**Case 2: activity polling.** Inspect the requests that the client builds with `order_by=updated_at`. Each needs `updated_at.gte` or `updated_at.gt`, and `organization_ids[]` is the only further filter permitted. A request that adds `user_ids[]` should be stopped before sending, as the API would reject it.

**Case 3: generated-file routing.** Supply a chat message whose `generated_files` array holds both a `claude_file_...` ID and a `claude_gen_file_...` ID. Content and metadata requests for both should target `/v1/compliance/apps/chats/generated-files/*`, which accepts the whole array and answers other ID forms with `Invalid claude_gen_file_id format`.

**Case 4: reworded message.** Only `GET /v1/compliance/apps/sessions/local/{session_id}/messages` returns the error for an oversized page of a very large session. Mock it with unfamiliar message text and `error.details.error_code` set to `transcript_page_read_limit_exceeded`. The client should still recognize it, because the code identifies the error and the wording can change.

**Case 5: switching direction.** Return that error partway through an `order=desc` read. The next request should have no `page` parameter and either no `order` or `order=asc`. The client should continue until `next_page` is `null`. Messages seen in both reads share an `id`, so each should be stored once.